**Q: Spinning up a brand-new agentic coding project on `claude-opus-5-6`. What request settings make a sensible baseline?**

For agentic coding on Claude Opus 5.6 through the Claude API, begin with three choices:

- Set `output_config.effort` to `medium`, which is the default. Effort is the main control over how much the model thinks.
- Set `max_tokens` to 128,000.
- Stream the response.

The large `max_tokens` value is there because thinking counts toward the limit even when it isn't returned, so a smaller number can cut off a long turn.

Treat `medium` as a starting point. Try several effort levels on your own tasks, `low` included, and compare quality, tokens, and cost per task. In Java and PHP the fields are `outputConfig.effort` and `maxTokens`; in C# and Go they are `OutputConfig.Effort` and `MaxTokens`.